`create-survey` is the part of Jotform's Survey Builder plugin for Claude that creates a new styled survey from an idea. It is meant for surveys that do not exist yet. An existing survey goes to `edit-survey` instead, which changes the survey's questions, their order or the design.